**Why a file read resolves with `null` (TypeScript Agent SDK)**

Two kinds of files are available to an application reading through a TypeScript Agent SDK session: regular files in the working directories (`cwd` and `additionalDirectories`, for example) and a few session files belonging to Claude Code, like tool results. That is the scope of `readFile()`, which is smaller than the Read tool's, and a request outside it resolves with `null`. Adding a wide `Read` allow rule won't extend that scope to other parts of the filesystem. Restrictions do carry over: a path matched by a `Read` deny or ask rule stays blocked.